# Designing a record of ZDR eligibility results

A platform that checks its end customers against Anthropic's zero data retention (ZDR) eligibility list has to record three things for each one: the list version's ID, the date and the result. The layout is the platform's own choice, since matching happens on its systems and customer names aren't sent to Anthropic for this check. The rules for matching suggest a shape.

| Legal entity | Primary domain | List version | Match | Result |
| --- | --- | --- | --- | --- |
| Harbor Foods Inc. | harborfoods.example | `elst_011CZkZEw1jJdr7oATSiWoB2` | Domain | Eligible: listed name is the contracting company |
| Harbor Logistics LLC | harborlogistics.example | same | None | Not eligible through the list |
| Quill Press Ltd. | quillpress.example | same | Name only | Pending verification |

(A date column belongs beside these.)

**One row per legal entity.** Harbor Logistics is a subsidiary of Harbor Foods, and it gets its own check. The parent's result carries over only with Anthropic's written confirmation. Government agencies are likewise checked one by one.

**Store the kind of match.** A hit in the CSV's `domains` column yields eligibility only when the row's `legal_name` is the company with the agreement. A hit on `legal_name` alone needs verification that it is that company. Some listed companies have no domains, and others have several, separated by semicolons.

**Keep the domain field clean.** It holds the company's primary domain, never a personal email domain such as `gmail.com`.

**Keep the version ID.** Each version is one complete CSV with an `elst_` ID, downloaded once and used for every row. When a new version appears, rows without a match are checked again. Those customers can also be assessed against any criteria that Anthropic approved in writing.

Either the platform's own tools or the account team's matching script can do the comparison.